Makerspace members pair new machines with a workshop assistant while chatting, and each machine announces its own commands. The Python backend, calling Claude Sonnet 5.6 through the Claude API, can't list those commands when a conversation begins.

The beta header `inline-tools-2026-09-15` fits. It enables mid-conversation tool changes (adding or removing tools between turns without losing the cached prefix) either by reference to a declared tool or by value. By value, a `tool_addition` block carries the full definition:

```python
{"role": "system", "content": [
    {"type": "tool_addition", "tool": {"type": "tool_definition", "definition": {
        "name": "start_laser_cut",
        "description": "Call this when the user asks to cut a design",
        "input_schema": {"type": "object", "properties": {"file": {"type": "string"}}},
    }}},
]}
```

The header works on the Claude API, Claude Platform on AWS, Claude Models on Google Cloud (Anthropic managed) and Microsoft Foundry. Bedrock Mantle and Vertex support references only. During the beta, the computer use and browser use tools can't be defined by value; they are declared in `tools` and added by reference.